# What a lesson plan copies, rewrites and discards from the Knowledge Graph

Anthropic's `k12-lesson-plan-creation` skill, in the k12-teacher-skills repository, draws on the Learning Commons Knowledge Graph for standards and curriculum materials. It handles the returned content in different ways depending on what the content is.

Standard statements are copied. In Social Studies, the skill looks up the authoritative statement for the topic and grade band so that the lesson rests on the actual standard rather than a paraphrase. That wording appears verbatim under `**Standard:**` in the lesson plan header and anchors the compelling question and the formative task.

Learning components are used directly but in limited number. For English Language Arts, the call `find_learning_components_from_standard(caseIdentifierUUID)`, which takes the resolved standard's identifier, yields up to 5 sub-skill descriptions if available. These become the SWBAT ("students will be able to") bullets in Section 2, and the rest is discarded.

OpenSciEd text is rewritten. A Science lesson reaches the materials through two calls:

```
find_curriculum_lessons(caseIdentifierUUID=<uuid from step 1>, author="OpenSciEd")
find_materials_for_lesson(lessonIdentifier, materialSource=["activity"])
```

Between them, Claude is told to select one lesson, ranking grade-level match ahead of closest topic match. Two of the six extracted items describe the unit: its anchoring phenomenon and its driving question. The other four are the lesson's investigative phenomenon or question, its position in the unit storyline, the foregrounded SEP(s) and CCC(s) (science and engineering practices and crosscutting concepts), and any specific routines or activity structures used. The skill forbids verbatim reproduction of OpenSciEd student-facing text, investigation prompts or discussion questions and requires that they "be rewritten as original content."